`prompts/04-translation-kickoff.md` in the Claude Code Migration Kit is a template with four placeholders to fill in. `[100]` is the batch size. `[TODO(port)]` stands for the migration's greppable markers, the TODO/PERF/BUG markers defined in §3 of the rulebook. `[implementer model]` and `[reviewer model]` come from the Model plan that was signed off at the feasibility gate. The prompt also says to replace the word "file" with whatever the work queue emits, for example modules or units.